Mei administers Jira for a publishing house. A colleague has just asked Claude to pull up an editorial ticket as a first test, and Mei wants to see the request from Atlassian's side. She searches the audit log for the colleague's name and wonders whether she is looking in the wrong place.

She should search for a different user. Claude Tag connects to Atlassian Cloud with an API token that belongs to a dedicated Atlassian account made for Claude, something like `claude@yourcompany.example.com`. When Claude fetches a Jira issue or a Confluence page through this connector, Atlassian's audit log records the call under that dedicated account.

So Mei looks in the audit log for the account whose email address was entered in the **Jira & Confluence** connect form, and finds the fetch listed there.